`anthropic_federation_issuer` is a resource in the Anthropic Terraform provider, which is in public beta and is installed from the source address `anthropics/anthropic`. The resource represents a registered external OIDC identity provider (IdP). Declaring one records that the organization trusts that IdP for the RFC 7523 jwt-bearer grant, the exchange in which a JWT from the issuer is presented as an assertion. Because the provider is beta pre-release software, Anthropic warns that breaking changes may require updates to a configuration.

```terraform
resource "anthropic_federation_issuer" "example_federation_issuer" {
  issuer_url = "https://token.actions.githubusercontent.com"
  name       = "github-actions"
}
```